Sandbox settings in Claude Code were changed in version 2.1.285 to limit what project settings can override. Project settings cannot widen or turn off a sandbox that an admin requires. They also cannot replace the proxy behind a managed deny list, extend a strict allowlist, or reopen read-denies that managed settings put in place.